To find coordinates for placing a signature, Claude can use the bounding boxes in `formFields`, which also give each field's name, type and page. That data comes back only if the PDF has fillable fields, alongside a `viewUUID` that identifies the viewer. Both are returned by `display_pdf`, the opening tool of the view-pdf skill in the pdf-viewer plugin. Its inputs are `url` for a local path or HTTPS address, an optional `page` that defaults to 1, and `elicit_form_inputs`, which asks the user to fill fields before display when set to `true`.